A recipe-management app pulls content from a Model Context Protocol (MCP) server and converts it for the Claude API with the Anthropic Python SDK's client-side helpers in `anthropic.lib.tools.mcp`. Most items convert cleanly, yet a few raise `UnsupportedMCPValueError`, and the developer can't see the pattern.

That error means the MCP value isn't supported by the Claude API. It can occur with an unsupported content type, an unsupported MIME type, or a resource link. He should inspect the failing items for each of these. For resource links the fix is specific: resolve the link with his own MCP client first, then pass the result to the conversion helper. Services written in other languages report the same failure under different names, `UnsupportedValueError` in Go and `AnthropicInvalidDataException` in Java and C#.